The 2026 State of AI Agents Report found that enterprises stood out on two outcomes expected from AI agents over the next 12 months. Cost savings or reduced operating expenses were expected by 40% of enterprises, 31% of startups and small and medium-sized businesses (SMBs) and 27% of mid-market companies. For higher quality or accuracy of outputs, the shares were 43%, 33% and 34% in the same order. The report says cost savings come from reducing manual effort and avoiding expensive errors, and that enterprises are particularly positioned to capture them at scale.